Raising a cap before someone is blocked requires knowing both what they have spent this month and what they are allowed. For June 2026 in a Claude Enterprise organization, begin with spend since the first of the month, using the Python SDK and the Usage and Cost Analytics API:

```python
cost_rows = client.beta.organization.analytics.cost.list(
    starting_at="2026-06-01T00:00:00Z",
    actor_types=["user_actor"],
    group_by=["actor"],
    limit=1000,
)
```

Take the IDs of the highest spenders, or of everyone over a dollar threshold, split them into batches, and pass each batch to the Spend Limits API with `client.beta.organization.spend_limits.effective.list(user_ids=[...], limit=100)`.